Half-finished code or a sentence that simply stops is what a Claude API client receives when a reply runs into its output limit. The model had no view of that limit, so nothing in the reply was shaped to fit under it. The correct treatment has two parts: count the attempt as failed, and do not retry while the cap is unchanged. The signal for detecting this case is the response's stop reason, `stop_reason: "max_tokens"`, named after the `max_tokens` request parameter.